A university librarian supports researchers who are curious about connecting Claude to scientific databases through ToolUniverse. They keep asking her the same things: can we see the tools first, how do we get started quickly, and where do we report a problem?

Each question has its own ToolUniverse resource. AIScientist.Tools is the interactive web platform, a live interface for discovering and executing tools, with 700+ scientific tools to explore. The ToolUniverse Documentation covers installation, usage and advanced features, and it includes a quick start tutorial for 5-minute setup. Peer support and collaboration happen in the ToolUniverse Slack Community, while bug reports and feature requests belong in GitHub Issues. Researchers who decide to use it with Claude install the ToolUniverse desktop extension in the Claude Desktop App under Settings > Extensions.